After a scheduled review, the calling code needs the session to resume, how the run ended, how many turns it took, what it cost, how many tool calls were denied, and the schema-shaped answer. In the Claude Cookbook's scheduled repository reviewer, built on the Claude Agent SDK for Python, all six come from one object: the run's final `ResultMessage`, through `session_id`, `subtype`, `num_turns`, `total_cost_usd`, `permission_denials` and `structured_output`. Two of them get guards, so that missing denials count as zero and a non-dictionary answer is never kept as the payload.

```python
outcome.denials = len(result.permission_denials or [])
if isinstance(result.structured_output, dict):
    outcome.payload = result.structured_output
```